**Streaming endpoint for a single session thread? Claude API beta.**

Use Stream Session Thread Events, which streams the events of one thread:

```
GET /anthropic/v1/sessions/{session_id}/threads/{thread_id}/stream
```

Note the ending of the path. The thread stream ends in `/stream` directly after `{thread_id}`, whereas the stream for a whole session is `GET /anthropic/v1/sessions/{session_id}/events/stream`.

One caution from the Claude API beta reference applies to your event handler: the result of a built-in tool call can be a `user.tool_result` event or an `agent.tool_result` event. A client reading the thread stream should handle both event types rather than assume that only one will appear.